**Showing evidence beside every extracted value in an app built on Claude**

A review screen that lists a lease's start date and monthly rent, each with its supporting passage, needs one citation per value. In the Claude API, structured outputs cannot supply this because it is incompatible with citations, so the structure comes from the prompt and from the application's own parser. The prompt names both fields, asks Claude to cite the document on each line, and allows only the value after the colon, without explanation or quotation. This technique is one-line-per-field prompting in the "field: value" form.